**Q: Isn't archiving just a soft delete? I expected a deny on `Delete*` to cover archiving environments on Claude Platform on AWS as well.**

AWS IAM treats them as two actions. `ArchiveEnvironment` authorizes `POST /v1/environments/{id}/archive`, and `DeleteEnvironment` authorizes `DELETE /v1/environments/{id}`. A deny on `aws-external-anthropic:Delete*` matches only the second, so archiving stays allowed. Shutting off every write route under `/v1/environments` takes five denies:

```text
aws-external-anthropic:CreateEnvironment
aws-external-anthropic:UpdateEnvironment
aws-external-anthropic:ArchiveEnvironment
aws-external-anthropic:DeleteEnvironment
aws-external-anthropic:ProcessEnvironmentWork
```

`CreateEnvironment` covers `POST /v1/environments`, and `UpdateEnvironment` covers `POST /v1/environments/{id}`. `ProcessEnvironmentWork` is the action that self-hosted sandbox workers use to handle environment work items.